One consistent algorithm can yield many images, with every seed number showing a different facet of what that algorithm can do. Users who move through the seed space in an interactive viewer find their own favorite results along the way. The analogy offered for this arrangement is a series of prints pulled from the same plate, and it comes from Anthropic's algorithmic-art skill, which guides Claude in making p5.js generative art and lives in the anthropics/skills repository.